**Q: We already have an expansion plan from the employment-legal plugin for one country. For the next country I figured we'd swap the name and reuse the same local-law briefing. Fine?**

No. The output of the international-expansion skill, in the employment-legal plugin of Anthropic's claude-for-legal repository, includes a "Jurisdiction assumption" notice saying the plan frames the expansion to the single country identified in intake. The notice ends: "If the plan is adapted for another country later, re-run the briefing."

The briefing is the structured request sent to outside counsel, and every substantive local-law answer comes from it. The skill's stated reason for re-running it is that local employment law, tax rules, employee-representation obligations and data-protection requirements vary materially by country, region, industry and headcount, and change frequently.